# Runbook: what changes when a TypeScript service fails over between Claude platforms

**Scope.** A TypeScript service calls Claude through Claude Platform on AWS (operated by Anthropic) and keeps Amazon Bedrock (operated by AWS) as a standby. The arrangement is possible because Claude Platform on AWS has its own capacity pool, separate from Amazon Bedrock and from the first-party Claude API. Running on several platforms and failing over between them is supported.

**Targets.** Each platform has its own host and API surface:

```text
Primary: Claude Platform on AWS
  host:    aws-external-anthropic.{region}.api.aws
  surface: /v1/{endpoint}

Standby A: bedrock-mantle
  host:    bedrock-mantle.{region}.api.aws
  surface: /anthropic/v1/messages

Standby B: bedrock-runtime
  host:    bedrock-runtime.{region}.amazonaws.com
  surface: Bedrock Converse / InvokeModel
```

**Steps.**

1. Switch the SDK client. The primary uses `AnthropicAws`, the TypeScript name of the `AnthropicAWS` client, which is in beta. Standby A uses `AnthropicBedrockMantle`. Standby B uses `AnthropicBedrock` or the Bedrock SDK.
2. Switch credentials if the service uses keys. The primary takes a Claude Platform on AWS API key, and both standbys take an Amazon Bedrock API key. AWS IAM (SigV4) is an authentication option on all three.
3. Compare API surfaces. The primary exposes the Claude API, Standby A serves the Messages API, and Standby B uses Converse or InvokeModel.

**Services in other languages.** The beta client for the primary is `anthropicaws.NewClient()` in Go, `AwsBackend` in Java, `AnthropicAwsClient` in C#, `aws::Client` in Rust, `Anthropic::AWSClient` in Ruby and `Anthropic\Aws\Client` in PHP.